**Headers accepted when archiving a vault credential**

*Writing a thin HTTP wrapper around the Claude API's vault calls. Which headers does credential archiving define, and what types are they?*

Three headers are defined for the beta Archive a Credential endpoint, `POST /v1/vaults/{vault_id}/credentials/{credential_id}/archive`, and all three are marked optional:

- `anthropic-version`, a string
- `anthropic-beta`, an array of AnthropicBeta values
- `anthropic-workspace-id`, a string

Note that `anthropic-beta` is the only one typed as an array. Although optional, `anthropic-version` and `anthropic-beta` appear in every example Anthropic gives for this endpoint, set to `2026-10-21` and `managed-agents-2026-04-01`. Only the Claude Platform on AWS example sends `anthropic-workspace-id`. The examples also authenticate, with a bearer token on the Claude API and Google Cloud and with SigV4 signing on AWS.